# Scope and visibility in the self-hosted Claude Managed Agents console

Two boundaries decide what a person sees after opening the console of a self-hosted Claude Managed Agents server. One is the server, and the other is the person's role.

The server boundary comes from what the console is. Your own server serves it as a webpage at the address of its API, and it displays only what is on that server. The Claude Console at platform.claude.com is a different thing despite the similar name.

The role boundary works the same way in the browser as it does in the API:

| Resource | Administrator | `developer` or `user` role |
|---|---|---|
| Environments | All | All |
| Agents, sessions, vaults, memory stores, skills | All | Only those created under the person's own sign-in |

Because visibility follows sign-in, the credential behind a request matters. People enter the console by clicking **Continue with SSO** and authenticating with the identity provider, and the console rejects the server API key as a way in. Work created with that key appears to administrators alone. The quickstart's agent and session fall into this group.

These rules shape the **Sessions** item in the sidebar, which is where you open any session besides the one you just started. Sessions that an application began through the API are opened there too, provided your role lets you see them.

Consider a nightly job that starts sessions with the server API key. An administrator selects **Sessions** and finds them. A colleague with the `developer` role selects the same item and finds only the sessions created under their own sign-in, even though both people see the same list of environments.